The Delinea Secret Server plugin for Claude, according to its listing in the Claude marketplace, lets users "find and use secrets without exposing passwords". The claim covers two actions, locating a secret and then using it, and attaches one condition, that passwords stay unexposed. This capability comes first among those the listing names for working with Delinea Secret Server and the Delinea Platform from Claude.